Model counts for keep-tail compaction, the Claude Messages API beta that summarizes older turns and has the application resend recent ones verbatim, differ from platform to platform:

- Claude API: 18
- Claude Models on Google Cloud (Google managed): 17
- Microsoft Foundry (hosted on Anthropic): 17
- Amazon Bedrock (bedrock-runtime): 16
- Claude Platform on AWS: 14
- Amazon Bedrock: 11
- Microsoft Foundry (hosted on Azure): 7

A model listed on one platform is therefore not necessarily listed on another.